**Q: I want Claude Code to stop asking before web fetches. Should my `allow` list say `WebFetch` or `WebFetch(domain:*)`?**

Either one lets Claude fetch without a permission prompt, so choose by what you want to happen to sandboxed commands, such as a `curl` run inside Claude Code's sandbox.

- `WebFetch`, the bare tool name, has no effect on which hosts sandboxed commands can reach.
- `WebFetch(domain:*)` additionally lets sandboxed commands reach any host that your sandbox settings don't refuse.

If prompt-free fetching is all you're after, the bare rule does that without widening sandbox network access. Pick `WebFetch(domain:*)` when you want both effects, and remember that its wildcard needs Claude Code v2.1.172 or later to match fetches.